**How to point the run1-toml parity harness at a local clone**

This guide covers the `examples/run1-toml` folder of Anthropic's Claude Code Migration Kit (GitHub: anthropics/code-migration-kit-with-claude-code), a starter kit for large-scale language migrations with Claude Code. The folder's parity harness, the tooling for checking that an original and its port match, is made up of two files: `py_side.py` and `node_side.mjs`.

1. **Set expectations first.** The contents of `examples/run1-toml` are artifacts kept from the kit's first dogfood run, its first self-trial. They are not demos built to be run.

2. **Get the kit.** The kit's quick start clones it inside or adjacent to the repository being migrated, with `<kit>` standing for the kit's location:

   ```
   git clone <kit> ./migration-kit
   ```

3. **Supply the Python source yourself.** The run migrated version 0.10.2 of toml, the MIT-licensed PyPI package from uiri and contributors. That package was analyzed during the run but never vendored (copied in), so cloning the kit does not give you its code.

4. **Set the two values that direct the harness to your local clone.**

   | Name | What it points to |
   |---|---|
   | `TOML_SRC` | the Python source checkout |
   | `TOML_TS_DIST` | the built TypeScript dist |

   `TOML_SRC` takes a checkout of source code, while `TOML_TS_DIST` takes the output of a TypeScript build.

The kit is published as reference code and is not actively maintained, and issues and PRs on the repository are not monitored.